Unsaved memory store files are lost if the sandboxes in a self-hosted Claude Managed Agents deployment are shut down without a running server. To protect those files during an upgrade, keep your server up until the sandboxes have stopped, whether you deploy with Kubernetes or Docker Compose. This step, stopping running work, marks the start of the maintenance window.